**knowledge-synthesis skill: rules on retained detail**

The knowledge-synthesis skill, found in the enterprise-search plugin of Anthropic's knowledge-work-plugins GitHub repository, has summarization rules about what a condensed answer must keep. Claude is told to preserve important nuance and caveats and to include enough detail that the user can decide whether to dig deeper. A further rule is conditional on size: if the result set was large, Claude should always offer to provide more detail.